**`custom3p_device_transfer_completed`**

`custom3p_device_transfer_completed` is a log record that reports a transfer of Claude Desktop data between devices in Claude for Government. When an administrator has set a **Telemetry endpoint**, the address of the agency's own OpenTelemetry collector, that collector gets one record for each saved export and each finished import. The record gives the user, the direction, and the number of sessions. No such record arrives while **Application event level (Claude Desktop)** is **Off**.